One marketplace listing trips a minor check, breaks a serious one and leaves a third undecided. The queue manager needs a single outcome for it and has been settling such ties by hand.

In the Claude Cookbook guide "Content policy enforcement with Claude," the Python engine's `evaluate(rules, fields, context=None)` runs every rule and chooses one decision by fixed precedence. A rule "fired" when its violation was confirmed and is "unknown" when it couldn't be determined:

```python
fired = [r for r in results if r.outcome == "fired"]
unknown = [r for r in results if r.outcome == "unknown"]
if any(r.action == "block" for r in fired): decision = "block"
elif fired: decision = "flag"
elif unknown: decision = "needs_review"
else: decision = "approve"
```

If the serious rule has action `block`, her listing gets `block`. `approve` comes only when no rule fired and none was unknown, and an unknown rule alone produces `needs_review` even when its action is `block`.